No SDK is installed on the bastion host where a ferry-timetable assistant's ops engineer works, so he will use cURL to register the company's Amazon S3 bucket with Anthropic. He needs to know what to put in the headers.

These are Admin API requests for customer-owned storage, the Enterprise Frontier Safeguards beta feature that keeps a workspace's Sealed Safety Data in your own bucket. Every such cURL request carries a version header, a beta header, and a bearer token:

```bash
headers=(
  -H "anthropic-version: 2026-10-21"
  -H "anthropic-beta: efs-2026-10-01"
  -H "authorization: Bearer $ANTHROPIC_AUTH_TOKEN"
)
```

`$ANTHROPIC_AUTH_TOKEN` holds an access token with the `org:admin` scope, belonging to an account that has the admin role. Because the token is short-lived, a 401 error means he should get a new one.